Counsel for a drywall anchor maker thinks the claim word "barb" plainly matches a ridge on the rival's product, and he is surprised when the draft chart marks that row as uncertain. The `/claim-chart` skill in Anthropic's claude-for-legal repository does this on purpose. When an element recites a structural noun with a common cognate (a closely related word) in the field's prior art, Claude defaults the row to `literal-construction-dependent` rather than `literal` and flags `structural-term-cognate` in `_constructions`. The default applies unless the specification expressly defines the term or an existing Markman order forecloses the ambiguity.

The skill's reason is that these terms are the most commonly disputed at Markman, so presuming a clean literal read under-flags risk. Counsel can demote the row to `literal` once a Markman order or specification definition forecloses the ambiguity.